# Troubleshooting: a resumed Claude Code session isn't in its worktree

**Symptom.** You resumed a Claude Code session that had been working in a git worktree, a separate checkout of the repository, but the session is running somewhere else.

**The directory was deleted.** Claude Code resumes in the directory you launched Claude from, reports that the worktree is gone, and clears the session's worktree binding.

**You passed `--fork-session`.** This result is expected. A fork begins in your launch directory, and Claude Code doesn't touch the original session's worktree.

**You launched from inside a worktree Claude Code can't vouch for.** This concerns any worktree other than one Claude Code created with git under `.claude/worktrees/`. Re-entry is declined for a worktree that is its own repository, for one without git metadata, and for a launch from a subdirectory of a worktree you made with `git worktree add`. Resume again from the main checkout.

**The worktree failed verification.** Before returning a session, Claude Code confirms that the worktree is still a checkout separate from the main one, and it declines to re-enter otherwise. For a git worktree it reads the git metadata. Missing metadata isn't an automatic failure: a worktree made by a `WorktreeCreate` hook, which replaces the git logic, can pass, although Claude Code still refuses some cases.

**You run a version older than v2.1.212.** Before v2.1.212, a non-interactive resume stayed in the starting directory, and `ExitWorktree`, the tool Claude uses to leave a worktree, reported that there was no active worktree session to exit. Once a resumed session is back inside its worktree, Claude can leave with `ExitWorktree` when the session has that tool.